Tomás is a regional trainer who will lead AI sessions at schools where nobody knows him. He wants the slides to introduce him, and his first idea is to build a separate one-slide presentation and switch windows at the start of the workshop.

That extra file isn't needed. The deck in Claude Academy's "AI Fluency for pK-12: Train the Trainer" kit includes a slide called "Meet your facilitator," which the presenter can personalize. Tomás opens the lesson "Deck and facilitator guide," goes to that slide and makes it his own. The personalization is saved in his browser, so his introduction appears as part of the workshop deck he presents from there.